**Getting an OS alert when Claude is done or waiting**

Developers who switch to another window during a long Claude Code turn in VS Code can have the operating system alert them when Claude has finished or is waiting for an answer. Two conditions apply: the extension must be v2.1.354 or newer, and the **New Look** design option, `claudeCode.newLook`, must be enabled. The alerts are off by default, and the setting that activates them is `claudeCode.systemNotifications`.